The hybrid approach combines solo investigation with fan-out, in that order. Anthropic's Python orchestration mode example for the Claude API recommends it to `claude-opus-5-6` as "a useful default" inside the description of `Workflow`, its custom tool for running subtasks as parallel agents. First the main agent scouts inline, within its own conversation, to discover the work-list. It then fans out over that list. The suggestion is the last sentence of the description's quality patterns paragraph: "A useful default is hybrid: scout inline first to discover the work-list, then fan out over it."